Working without an SDK, a developer can still produce a Claude Managed Agents agent with three built-in tools switched off: `bash` and the web tools `web_fetch` and `web_search`. It takes four headers, including `anthropic-version: 2026-10-21` and `anthropic-beta: managed-agents-2026-04-01`, and a JSON body that lists those tools in `configs`. Because the policy is `auto`, tool calls may wait for approval; with no one watching, reply `deny` instead of allowing them all. The cURL call goes to `POST /v1/agents`.

```bash
HEADERS=(
  -H "Content-Type: application/json"
  -H "x-api-key: $ANTHROPIC_API_KEY"
  -H "anthropic-version: 2026-10-21"
  -H "anthropic-beta: managed-agents-2026-04-01"
)

curl -X POST https://api.anthropic.com/v1/agents "${HEADERS[@]}" -d '{"name": "Restricted Agent", "model": "claude-opus-5-6", "tools": [{"type": "agent_toolset_20260401", "default_config": {"enabled": true, "permission_policy": {"type": "auto"}}, "configs": [{"name": "bash", "enabled": false}, {"name": "web_fetch", "enabled": false}, {"name": "web_search", "enabled": false}]}]}'
```